**Q: I'm scoping the work to let Claude Managed Agents authenticate to our MCP service with grants. What has to be true of our infrastructure first?**

Workload authorization grants (beta, available by request) are JWTs that Anthropic exchanges at your token endpoint for an access token, and they place requirements on two servers.

Your MCP server must implement MCP authorization, use the streamable HTTP transport, and be reachable at a public `https` URL on the default port.

Your OAuth authorization server must accept JWT bearer token requests as defined in RFC 7523, and it must accept them without client authentication, since Anthropic sends no client ID or secret. It must also let you inspect the JWT's header and claims, because verifying a grant means checking values such as `typ`, `iss` and `aud`.